A marketplace category manager has a chart of weekly orders from Claude Tag and several follow-up questions. He also needs a separate look at seller onboarding, and he is tempted to drop that into the same place to keep everything together.

Claude Tag treats a thread as one continuing conversation, in which each reply builds on the one before. His follow-ups on orders can therefore be brief, such as "now split it by country" or "same thing for last quarter," posted as replies under the chart from the data warehouse. For the same reason, each task belongs in its own thread. Seller onboarding gets a new message in the channel, which starts a fresh conversation and should state the metric and the time period.